Two consecutive failures of the same step are enough to halt a `/math-proof:siege` run when the step belongs to the judge, the sub-agent that plans questions and maintains the claims ledger. Failure here means an error or a launch that wrote none of its files, and the session then reports the state of the run. A single errored or interrupted return does not end anything; the math-proof plugin's skill answers it with one immediate relaunch of that judge step.